A chess-coaching app suggested an odd move, and its developer would like to know which stored record includes the thinking that came before the answer. The workspace's data goes to a bucket in his own cloud account.

With Enterprise Frontier Safeguards (EFS, in beta), customer-owned storage can hold three categories, each with its own listed contents:

- **Sealed Safety Data:** prompts, responses, and model reasoning, encrypted in Anthropic's format.
- **Transcript:** a readable copy of a prompt and response.
- **Safety Correspondence:** Safety Cases, Safety Notices, and Safety Case Responses, and never prompts and responses.

Model reasoning is named only under Sealed Safety Data. That category is meant for automated safety monitoring, and his team can't read it even though they own the bucket. What he can study is the Transcript, with the prompt and the response that suggested the move.